**Q: My schedule changed and I can't keep up my role in the MCP project. Do I need a good reason to quit, and does my name get erased?**

You don't need any particular reason, and your recognition stays. The Model Context Protocol (MCP) project lets you step down from any role for any reason. Tell the WG Lead (working group lead), IG Facilitator (interest group facilitator), Maintainer or Core Maintainer you work with, hand over your open work, and move to emeritus status.

As an emeritus role-holder you keep your recognition in `MAINTAINERS.md` and in release notes. You no longer hold any duties, and you no longer hold the privileges that came with the role.